**`parentSettingsBehavior` and the policy Claude Desktop passes to Claude Code**

`parentSettingsBehavior` matters to administrators who add managed settings for Claude Code. Claude Desktop passes a policy to Claude Code, and unless the highest-priority managed source sets `parentSettingsBehavior` to `"merge"`, Claude Code can drop that policy. If only Desktop turned the Bash sandbox on, dropping the policy turns the sandbox off. Check when Claude Code applies Desktop's policy before you add managed settings. On Windows, creating a managed settings file also means users lose WSL sessions until you allow them.